**I made subagents non-blocking and Claude Fable 5.1 still sits and waits. Did I break something?**

*I expected the lead to stay busy on every run now. In plenty of my traces it launches a subagent and then simply waits for it.*

Waiting alone doesn't mean your setup is wrong. Even when the harness allows it to continue, a Claude Fable 5.1 lead agent (the model delegating to subagents) often waits. The speedup on coding tasks comes from the other runs, where the lead picks up different work while its subagents are going. Those runs are what pull the average completion time down, so judge the change across many runs and not from a single trace.